A developer at a furniture retailer manages the link between Claude and a warehouse system through Argo CD. Her plan is simple: edit the chart in Git to the newest one and let it sync. The tunnel's page in claude.ai carries the banner "This is a beta tunnel".

That plan must be dropped. In Claude Enterprise, an MCP tunnel with this banner runs Helm chart 2 (or earlier) or the research preview's Docker Compose file, and it can't be upgraded in place. She should never change the old install's chart, because with Argo CD or `helm template` nothing stops chart 3 from replacing it.

The correct route is replacement. She sets up a new tunnel next to the old install under the name `mcp-tunnel-3`, moves members to new connectors, and keeps the old tunnel working until it is replaced.